**The first-start question for new users**

The first-start question in Claude Desktop on third-party platforms (3P), version 20.3155.0 or later, asks a new user what kind of work they do before the home screen appears. A user counts as new when the app's data folder for their account on the device holds nothing from earlier use, so updating the app doesn't trigger it. The app also skips it on a Windows virtual desktop that it recognizes as one that resets when users sign out. While product analytics are on, they can include the answer.